An online furniture retailer wants fresh descriptions for its whole catalog. The developer's Go script sends one product at a time to Claude and waits for each answer, paying the full rate. Nobody is waiting on the other end, since the copy team reviews the text the next morning.

This job suits the Message Batches API on Claude Platform, reached at `POST /v1/messages/batches`. It takes ordinary Messages API requests and processes them asynchronously: the caller submits a group of requests, called a batch, and collects the answers later instead of holding out for each reply. In exchange, the requests are billed at 50% of standard prices.

In the Anthropic Go SDK, the retailer submits the product prompts with `client.Messages.Batches.New`, checks progress with `client.Messages.Batches.Get`, and reads the finished descriptions with `client.Messages.Batches.ResultsStreaming`.